In Anthropic's claude-for-legal repository, the law-student plugin's cold-start-interview skill has Claude warn law students and recent graduates: "Don't paste real client facts into this plugin." The warning covers users in a clinic, externship or summer job whose study question ends up touching a real matter. The skill classes that as a supervised-practice situation and not study, and tells the user to stop and either use the clinic's or job's approved workflow or talk to their supervising attorney.